**Can I put my MCP App's buttons right up against the edge when it's in Claude's side panel?**

Keep them within `safeAreaInsets` instead. An MCP App view, meaning one rendered instance of your app's UI in Claude, should place its controls inside the insets that Claude reports. The side panel is the area next to the conversation on the web and in Claude Desktop, and there Claude reports an inset on the edge next to the conversation. If you planned a toolbar or a button along that edge, move it inward by the reported inset so that it falls within the safe area.